**Two Ways to Frame a Skill, and Five Patterns to Build It**

Chapter 06 of Anthropic's "The Complete Guide to Building Skills for Claude," titled "Patterns and troubleshooting," describes five patterns for structuring a skill: sequential workflow orchestration, multi-MCP coordination, iterative refinement, context-aware tool selection, and domain-specific intelligence. (MCP here refers to the connections through which Claude calls the tools of services such as Notion or Slack.) According to the guide, these patterns emerged from skills created by early adopters and internal teams. They are presented as common approaches that have been seen to work well, not as prescriptive templates.

Before the patterns, the guide asks the author to decide how the skill is framed, and it uses a trip to Home Depot to explain the choice. One shopper walks in with a problem, "I need to fix a kitchen cabinet," and an employee points to the right tools. Another picks out a new drill and asks how to use it for a specific job.

The first shopper corresponds to a problem-first skill. Its starting point is a need such as "I need to set up a project workspace," and the skill orchestrates the right MCP calls in the right sequence. Users describe outcomes; the skill handles the tools.

The second shopper corresponds to a tool-first skill. Here the starting point is access, for example "I have Notion MCP connected," and the skill teaches Claude the optimal workflows and best practices. Users have access; the skill provides expertise.

Most skills lean one direction, the guide says, and knowing which framing fits a use case helps in choosing the right pattern.